**I believe the Zoom Video SDK Qt quickstart can run on a server with no display. True? And what do I install to build it?**

True: set `QT_QPA_PLATFORM=offscreen` when launching `./run_qt_demo.sh`. Wayland uses `QT_QPA_PLATFORM=wayland`, and X11 forwarding uses `ssh -X` with `DISPLAY` set. The Zoom plugin's video-sdk/linux skill lists four packages and exports `Qt6_DIR` before building:

```bash
sudo apt install -y qt6-base-dev qt6-tools-dev libasound2-dev cmake

cd videosdk-linux-qt-quickstart/src
mkdir build && cd build
export Qt6_DIR=/usr/lib/x86_64-linux-gnu/cmake/Qt6
cmake .. && make -j$(nproc)

# Desktop
./run_qt_demo.sh

# Headless/Server
QT_QPA_PLATFORM=offscreen ./run_qt_demo.sh

# Wayland
QT_QPA_PLATFORM=wayland ./run_qt_demo.sh

# X11 with SSH forwarding
ssh -X user@host
export DISPLAY=:10.0
./run_qt_demo.sh
```

The launch lines are alternatives, one for each environment.